# Decision Guide: Does Your Message Fit the Zoom Video SDK Command Channel?

The command channel is the Zoom Video SDK's route for custom data between participants in a session. The checks below use the limits and recommendations given in the Web command channel example of the Zoom plugin in Anthropic's knowledge-work-plugins repository.

**What kind of data is it?** The example names application-specific signaling, session transfer or waiting room coordination, real-time collaboration data and custom control messages as use cases.

**Are sender and receiver in the same session?** They have to be. The channel is session-scoped and does not reach from one session into another.

**How often will messages go out?** The maximum rate is 60 messages per second.

**How large is each message?** About 1KB is the recommended maximum size.

**Must every message arrive?** The channel cannot promise that. Its reliability is best effort, and delivery is not guaranteed.

**Who should receive it?** On Web, the choice is made in the call to `send` on `cmdClient`, the object that `client.getCommandClient()` returns:

```javascript
cmdClient.send(message);          // broadcast to all participants in the session
cmdClient.send(message, userId);  // one specific participant
```

**Will native clients take part?** If Linux or Windows participants share the session, the message format should be a JSON string, which the example recommends for cross-platform compatibility. The platforms hold text differently: Web as a JavaScript string, Linux as `const char*` in UTF-8, and Windows as the wide type `const wchar_t*`.

A small JSON control message sent at a modest rate within one session, where an occasional loss is acceptable, satisfies all of these conditions.